**Is there a way to just ask Claude about our Bitsight ratings instead of clicking around?**

Yes. The Claude marketplace lists a Bitsight plugin that lets you put questions to Claude in plain language about five kinds of Bitsight information: security ratings, vendor risk, findings, alerts, and threat intelligence. It runs on the Bitsight access you already have, so the questions you can ask are tied to your existing account. A request such as "which alerts do we have on this vendor?" is typed as an ordinary sentence, with no query syntax to learn first.